**Do the Admin API and the test mock come as separate Rust crates from Anthropic? I can't find them in the default install.**

Both live inside the same `anthropic` crate, Anthropic's beta Rust SDK for the Claude API, and each is switched on with a Cargo feature. A plain `cargo add anthropic` is therefore followed by whichever of these you need:

```bash
# Admin API
cargo add anthropic --features admin

# Mock for tests, as a dev dependency
cargo add --dev anthropic --features test-util
```

The `admin` feature is what enables Admin API calls. The `test-util` feature supplies the mock, `anthropic::transport::mock::MockHttpClient`, and the `--dev` flag records it as a dev dependency, since it serves your tests.